**Q: Which fields tell me whether we use our own encryption key and whether activity logging is on? There's also a "frontier" one I don't recognize.**

All three come from the Compliance API endpoint `GET /v1/compliance/organizations/{organization_id}/settings`.

`cmek_enabled` (admin setting "Encryption keys") reports whether the organization uses a customer-managed encryption key, or CMEK. It is reported for Claude Enterprise organizations.

`compliance_api_logging_enabled` (admin setting "Compliance API") reports whether the organization's activities are recorded for the Compliance API. It is omitted on plans without the Compliance API.

The unfamiliar one, `frontier_data_use_enabled`, reports whether the frontier services data use setting is on.